**Inspect, modify or remove a vault from the same URL**

A small HTTP wrapper around Claude Managed Agents (beta) can build one URL per vault and vary only the method. The vault here is the Anthropic-managed store for credentials. To see its details, the wrapper sends `GET` (GetVault). To change it, the method is `POST` (UpdateVault). To delete it, the wrapper uses `DELETE` (DeleteVault). The shared path is `/v1/vaults/{vault_id}`, with the vault's ID filled in.

```
DELETE /v1/vaults/{vault_id}
```